**`patch-spec.md` and its division of labour**

`patch-spec.md`, the patch products specification of the Claude Security plugin for Claude Code, follows the same arrangement as the plugin's `report-spec.md`. In its words, "the model narrates and decides, the script writes the files." The script in this case is `patch_artifacts.py`. The stated result of the split is that no diff byte and no confidence claim is ever re-typed by a model on its way to the user.